**Sandbox requirements and `--sudo` for `claude-security`**

The sandbox used by `claude-security`, the Claude Security plugin's shell command for vulnerability scans, runs only on Linux. It requires kernel 5.19 or later on x86-64 or arm64, Python 3.10 or later, and a user other than root. The `--sudo` flag sets up the sandbox with `sudo`, and you add it on Ubuntu 24.04 or later:

```bash
claude-security --provider anthropic --sudo
```

If your system doesn't meet these requirements, run the scan in a Claude Code session.